After his script removes a Claude project, a platform engineer wants to write a log line confirming what happened and which project it was. The reply contains two fields that look like identifiers, and he is unsure which to record.

Deleting a project through the Claude Compliance API uses this call:

```
DELETE /v1/compliance/apps/projects/{project_id}
```

It returns a `ProjectDeleteResponse`. Its optional `type` field is the constant string `"claude_project_deleted"`, which confirms deletion and is also the field's default. `claude_project_id` holds the ID of the Claude project that was deleted, and this is the one to log.

The other field, `id`, is deprecated in favor of `claude_project_id`. It always has the same value, so switching existing code from `id` to `claude_project_id` changes nothing in what gets recorded.